**My Claude Haiku 5.5 chat runs with thinking disabled. When I switch from `low` to `medium` effort on a later message, I get a 400, even though both levels allow thinking to be off. What's wrong?**

The error comes from combining disabled thinking with a mid-conversation change. On supported platforms, Claude Haiku 5.5 lets you alter effort, the setting that controls token spending, through a per-message `output_config`. Once you send `thinking: {"type": "disabled"}`, though, the level is fixed for the conversation, and a per-message `output_config.effort` naming a different level is rejected with a 400 error.

If you need a different effort from turn to turn, run with adaptive thinking. Either drop the `thinking` field or send `thinking: {"type": "adaptive"}`.